Yusuf set `ANTHROPIC_DEFAULT_MODEL=haiku` so that his Claude Code sessions for small scripting chores would begin on the fast model. Nothing changed, although he was on a version newer than the required v2.1.236.

The value was the problem. Claude Code ignores the variable, and the Default option resolves as though it were unset, in these cases:

* It is set to `default`, `inherit`, `opusplan`, or `haiku`.
* `enforceAvailableModels` is on.
* The organization's model restrictions exclude the model.
* The model isn't available to the account.

Yusuf can select Haiku another way, such as launching with `claude --model haiku`.

Restrictions leave some room for two aliases. If the variable is set to `opus` or `sonnet` and the organization excludes version 5.6 of that model, Claude Code can use the newest allowed version instead.